# Reference card: what a Claude OpenTelemetry span carries in each mode

A span is one step in an OpenTelemetry trace, such as a model request or a tool use. Whether spans from the Claude API and the Anthropic SDK contain model prompts and responses depends on a setting called the content mode. Every destination has one, chosen when you add the destination in the Console, and every SDK client has one, chosen when you configure the SDK.

| | Metadata only | Full content |
|---|---|---|
| SDK value | `metadata_only` | `content` |
| Default | Yes | No |
| Identifiers, timing, status, token counts | Included | Included |
| Agent and tool names and descriptions, MCP server names | Included | Included |
| Model prompts and responses | Left out | Included |

The names and descriptions in the fourth row are text that you choose, and they are exported even in the default mode.

**What Full content is for.** It gives the most visibility. You can find out why a run failed or took long, read entire conversations, and turn real traces into evals.

**Where the text lands.** On the `anthropic.messages.create` server span, three attributes hold it:

- `gen_ai.system_instructions`: the system prompt
- `gen_ai.input.messages`: the messages in the request
- `gen_ai.output.messages`: the response

**What is not copied.** An image or a document shows up only as its type.

**Check before enabling.** The exported content is stored by your observability platform, whose own access and retention settings govern it. Confirm that those settings satisfy your organization's requirements.